An IT manager at a regional freight company already works in Claude most days and wonders whether she can start simulated attacks on her company's systems from there too. The Claude marketplace has a plugin for this called Horizon3 NodeZero. Its tagline reads "Run NodeZero pentests, analyze exploits & verify fixes." A pentest, short for penetration test, is an authorized attempt to break into systems in order to find their weaknesses, and an exploit is a way of taking advantage of such a weakness. The tagline's three parts match her goal: run the test, study the exploits, and check the repairs. To install the plugin, she opens its listing at claude.com/marketplace/plugins/horizon3-nodezero and selects the "Add to Claude" button, which opens in a new tab.